**Clearing leftover work from sessions after an unpause**

Sessions on a self-hosted Claude Managed Agents server may carry unfinished turns past a pause. Clearing them is an administrator's job that covers every session not yet ended, plus those of coordinators that use the agent and aren't paused. Interrupt, let a few seconds pass, check the status, and view the latest events first through `order` with the value `desc`. The check is needed because an interrupted agent may reply to an older message and use tools. The event to send, alone, is `user.interrupt`.